Every weekday, Claude prepares a standup digest for Tomasz, who leads a warehouse software team. The digest arrives on time, but one step that relies on a particular tool from his project management connector never happens, and the run doesn't stop to wait for him.

One likely cause lies in how Claude's scheduled tasks, a paid-plan feature for recurring work, treat certain connector tools. A connector can mark a tool as needing a person. When it does, scheduled tasks go on without that tool. Tomasz should write the task's instructions so that the digest doesn't depend on it.

This case differs from a tool set to **Always ask** or one for which his organization requires approval. With those tools, a scheduled task may wait for his answer or may finish without the tool.